Three nested attributes describe tool permissions for a Managed Agents agent on Amazon Bedrock when it is read with the public-beta Anthropic Terraform provider: `auto`, `always_ask` and `always_allow`. All three are read-only. The set repeats for custom tools, for entries in an MCP toolset's `configs` list, for an MCP toolset's default configuration and for the agent toolset's default configuration. In each of these places, the `anthropic_beta_bedrock_agent` data source groups them under an attribute named `permission_policy`.

```text
tools.custom.permission_policy
tools.mcp_toolset.configs.permission_policy
tools.mcp_toolset.default_config.permission_policy
tools.agent_toolset_20260401.default_config.permission_policy
```